Anthropic's article "Build responsive web layouts" (October 10, 2025) gives a first step for repairing broken responsive navigation: identify the exact viewport width at which it breaks, using the browser's responsive mode. The article then names the issues commonly found. Navigation items may wrap unexpectedly, there may be insufficient space for menu text, or dropdown menus may extend beyond the viewport boundaries.